Four things that can go wrong when scANVI transfers cell type labels from an annotated reference atlas to unannotated query cells have a documented cause and fix: a large number of predictions come out with low confidence, predictions are wrong, genes fail to match between the datasets, or all cells get one identical label. These four problems make up the troubleshooting table in the label transfer reference, `label_transfer.md`, which belongs to the scvi-tools skill in Anthropic's bio-research plugin.